**A post-restore agent list is incomplete**

The agent list from `GET /v1/agents?include_archived=true`, when first read after a self-hosted Claude Managed Agents database restore, lacks any pause made after the backup. It still has a use: note each agent whose `status.type` is `pausing` or `paused`. Then, as an administrator, pause every agent, archived agents included. Later you may unpause an agent that you didn't note, but only when you are sure it wasn't paused before the restore.